**Self-Check: True or False on Claude Managed Agents**

**1. Each of the core concepts has its own API path.**
False. Agent (`/v1/agents`), Session (`/v1/sessions`) and Environment (`/v1/environments`) have endpoints. The fourth concept, the Container, has none.

**2. The agent loop runs inside the container.**
False. The container is isolated compute for tool execution, such as bash, file operations and code. Anthropic's orchestration layer hosts the loop, which operates on the container by way of tool calls.

**3. A flow can open by creating a session and skip the agent.**
False. A session refers to an existing agent by its ID, so `POST /v1/agents` always comes first.

**4. A session can use a different system prompt from the one on its agent.**
True. `model`, `system` and `tools` are set on the agent object, and a session can override them. The override lasts for that session only.

**5. `user.message` is a settle event.**
False. Settle events are the ones that resolve work already under way and do not begin new work. The list is `user.interrupt`, `user.custom_tool_result`, `user.tool_result` and `user.tool_confirmation`.

**6. A session whose status is `terminated` must have failed.**
False. The status covers both a session that completed and one that hit an unrecoverable error. Fetching the session is how you find out which happened.

**7. A `terminated` session can be put back to work.**
False. Whatever the cause, the state is irreversible and the session is unusable.